The countdown set by `ReviewExpiryDays` (`review_expiry_days` for Terraform users) doesn't wait for a review to finish. In a customer-owned Amazon S3 bucket for Enterprise Frontier Safeguards (EFS, beta), this number gives the days after which Safety Case files and your team's responses expire, and a file expires whether its review is complete or not. For that reason, ask your Anthropic account team before you choose a low number. The default is 2,555 days.